**Traffic shares behind the support-desk worklist**

Fifty-six percent of traces belonged to the first planned change in Anthropic's single-agent-loop-kit support-desk example, a merge of `orders` and `shipping`. Two folds followed in the as-tool plan of 2026-10-09: `returns` at 25%, which becomes a skill plus tools and, as the first fold, makes the router the main agent, and then `account` at 15%. Last, at 12%, came calling `diagnostics` as a tool that returns a structured result. Together these four steps formed the plan's default worklist order.